**Finding out whether Claude can reach your tracker or repository**

Before relying on Claude to track a project in Slack, it helps to confirm that the channel is connected to the right tools, for example Linear, Jira, Asana or GitHub. The check is a question posted in the channel itself: `@Claude what can you access from this channel?` A missing connection is something an admin can add. This question is the way to review a Slack channel's connections in Claude Tag.